**Setting the feature list aside, what does Zencoder's founder actually say he's trying to change about software development?**

Andrew Filev, who founded the AI coding agent company Zencoder, wanted to change how enterprise teams approach software development. Anthropic's case study describes his goal as turning AI into a natural extension of what developers already do, rather than another system to wrangle. Filev put it in these words: "Zencoder wants to change how software gets built by automating the boring stuff so you can focus on what matters."